An agent that has fixed authentication token validation and updated a user model still has a failing test to chase. Claude can capture this in a few plain lines: a session label, bullets for finished work such as "Updated user model to handle edge cases", a "Next:" bullet that targets the `user_management` failures (test #2), and a "Note:" bullet against removing tests because functionality could go missing. That layout, labeled as session 3, is the example `progress.txt` for state tracking in long-running Claude tasks.